"Forum-Derived Top Questions (Contact Center)" is a reference file in the Zoom plugin, a partner-built Claude plugin kept in Anthropic's knowledge-work-plugins GitHub repository. It serves as a checklist of the most common recent Developer Forum asks about Zoom Contact Center integrations. Each topic lists the common asks and then gives an answer pattern for them. The file lives at `partner-built/zoom-plugin/skills/contact-center/references/forum-top-questions.md`.